**What keeps someone from typing random codes at `/device` on a Claude apps gateway until they hit a coworker's?**

The `rate_limits.device_verify` limit does that job. During device-grant sign-in, a `user_code` is submitted at `/device`, and the gateway limits those submissions per IP address. The defaults are `max` 10 within a `window_seconds` of 600, or ten submissions per address in ten minutes. Written out in `gateway.yaml`, they look like this:

```yaml
rate_limits:
  device_verify:
    max: 10
    window_seconds: 600
```

You get these values without writing the block at all. Because this limit is what prevents a person from guessing another developer's code, a higher `max` also allows more guesses from each address. It covers sign-in only and doesn't touch `/v1/messages` inference.